# Four Mistaken Assumptions About Anthropic's Python Ticket Classifier

Anthropic's example routes support tickets by asking Claude Haiku 5.5 for a summary and an intent (the ticket's category), each in its own XML tag. It exists in a deployment version and an evaluation version. Developers reading it quickly can get these points wrong.

**"The evaluation must use different request settings."** Both versions create their client with `anthropic.Anthropic()`, set `DEFAULT_MODEL = "claude-haiku-5-5"`, and pass `max_tokens=2048` and `output_config={"effort": "low"}`.

**"The response is streamed."** It is not. Summary and intent are pulled out of the finished response in a single pass, so the example does without streaming, and the deployment call spells this out with `stream=False`.

**"A reply with a missing tag crashes the function."** An absent `<summary>` or `<intent>` tag produces an empty string instead. With `intent_match` and `summary_match` holding the results of the regular expression searches, the assignments are:

```python
summary = summary_match.group(1).strip() if summary_match else ""
intent = intent_match.group(1).strip() if intent_match else ""
```

Calling code can therefore receive `""` as an intent with no exception raised.

**"A refusal is treated the same way everywhere."** When Claude declines, `message.stop_reason` is `"refusal"`, and the two versions diverge. The deployed function halts, because a declined response offers no complete text to parse:

```python
if message.stop_reason == "refusal":
    raise RuntimeError("Claude declined to classify this ticket.")
```

The evaluation function raises nothing. It marks that test ticket as a wrong classification, so a single refusal does not end the run.